While sketching a helper function, a backend developer called Tobias wonders how many arguments it needs in order to say which Claude artifact text to fetch. His first draft takes an artifact's name, a version number and a date.

One argument is enough. The Download artifact content endpoint of the Claude API's Compliance API selects what to download by a specific artifact version, and its only path parameter is `artifact_version_id`, a string. That ID refers to a version of the artifact, so a name, number or date has no place in the path:

```
GET /v1/compliance/apps/artifacts/{artifact_version_id}/content
```

Tobias cuts his function down to a single string argument, inserts it between `/artifacts/` and `/content`, and receives the full text content of that version. If he wants the text of two versions, he makes two requests, each with its own `artifact_version_id`. The endpoint is meant for compliance purposes.